The Admin API, which manages a Claude Platform organization's members, workspaces, invites and API keys programmatically, accepts three kinds of credential. The first is a Console Admin API key. The second is an access token carrying the `org:admin` scope. The third is a personal key or a service account key that is scoped to the organization. Some endpoints, such as those for service accounts, take only the access token.